The Claude API through Microsoft Foundry is eligible under Anthropic's Business Associate Agreement (BAA) when the HIPAA configuration is enabled. Eligibility applies to both hosting options, Anthropic-hosted and Microsoft-hosted. Foundry does not offer every feature, however: some, such as the Compliance API, are not available there.